**Worked example: a product team handles bug reports with Claude's Integrations**

Suppose a product team uses Intercom for user conversations, Linear for bugs, and Atlassian's Jira and Confluence for planning. The scenario is illustrative, and the capabilities are those Anthropic described on May 1, 2025, when it announced Integrations, a way to connect apps and tools to Claude.

**Setup.** The team lead connects the tools to Claude. According to Anthropic, this gives Claude deep context about the work, including project histories, task statuses and organizational knowledge, and lets it take actions across every surface.

**Reports arrive.** Users write in about a fault. Fin, Intercom's AI agent, had become an MCP client by the time of the announcement. MCP, the Model Context Protocol, is an open standard connecting AI apps to tools and data. Fin can take actions like filing the bugs in Linear.

**Diagnosis.** The lead chats with Claude to identify patterns and debug, using Intercom's conversation history and user attributes. The workflow from user feedback to bug resolution can stay in one conversation.

**A wider question.** To study the problem more fully, the lead toggles on the Research button. Claude's advanced Research splits the request into smaller parts, investigates each deeply across what can be hundreds of internal and external sources, and compiles a comprehensive report.

**Follow-up work.** With access to Jira and Confluence, Claude can collaborate on managing tasks and building new products. The lead asks it to summarize several Confluence pages and create multiple Jira work items at once.